**Our build pipeline produces either an archive or loose files. Which one does the Claude Skills upload accept, and where do the file names come from?**

It accepts both. You can send a custom Skill as a single zip archive or as individual file objects. For a Skill directory called `financial_skill/`, this command builds the archive:

```bash
zip -r financial_skill.zip financial_skill/
```

Names come from what you attach to each uploaded file. In a cURL request, that is the `;filename=` suffix. In the SDKs, it is the file name argument you pass along with the file. The Claude API identifies each file by that attached name, so set it deliberately in your pipeline.